**Python worker, big `SYSTEM_PROMPT`, Claude Opus 5.6. What do I run at boot to get it cached?**

Run a zero-output request through the Python SDK, with the `cache_control` marker on the system block:

```python
client.messages.create(
    model="claude-opus-5-6",
    max_tokens=0,
    thinking={"type": "adaptive"},
    output_config={"effort": "high"},
    system=[{
        "type": "text",
        "text": SYSTEM_PROMPT,
        "cache_control": {"type": "ephemeral"},
    }],
    messages=[{"role": "user", "content": "warmup"}],
)
```

The `thinking` and `effort` values here are examples, so swap in whatever your real traffic sends. Both settings are rendered into the prompt, and a mismatch can write a Claude API cache entry that real requests never hit. `max_tokens: 0` rejects `thinking.type: "enabled"`, so extended-thinking traffic can't be matched. It also rejects `stream: true`. The entry still expires with its TTL (time to live), which is 5 minutes for the default cache.